An architecture practice has asked Ingrid to let partners present drawings from their screens inside the firm's own Windows meeting tool. Her app already shows faces, but she can't tell where the presented screen is supposed to appear.

In Custom UI mode of the Zoom Meeting SDK for Windows, where the app provides the meeting window, screen shares have a dedicated object. The partner-built Zoom plugin in anthropics/knowledge-work-plugins describes the share render as a separate SDK child window for displaying screen shares, distinct from the video container that holds participants' video. The Custom UI manager, `pMgr`, creates it:

```cpp
pMgr->CreateShareRender(&pShareRender, hParentWnd, rc);
pShareRender->SetEvent(&shareListener);
pShareRender->Hide(); // Hidden until someone shares
```

Ingrid passes her own window as `hParentWnd` along with the rectangle `rc`. She attaches a listener with `SetEvent`, then calls `Hide()` so the share window stays out of view until a participant starts sharing.